**Q: Two things about the MCP Inspector CLI: how do I fetch a prompt, and can I still use `logging/setLevel` on any server?**

Start with `prompts/list`, which needs no companion flags. Then call `prompts/get`, which requires `--prompt-name` and optionally takes `--prompt-args` as `key=value` pairs:

```bash
mcp-inspector --cli node build/index.js --method prompts/list

mcp-inspector --cli node build/index.js --method prompts/get \
  --prompt-name <name> --prompt-args price=1.50
```

Logging is more limited than you expect. `logging/setLevel` requires `--log-level`, and it works only in the legacy protocol era of the Model Context Protocol. Modern servers opt in per request instead, so the method doesn't apply to them.